The server certificate key for an MCP tunnel in Claude Enterprise can be RSA or ECDSA when you issue the certificate yourself. An RSA key must be 2,048 bits or larger. An ECDSA key must be on one of the named curves P-256, P-384, or P-521. With either algorithm, the key must have no passphrase.